**Then and now: how BAM's Chief AI Officer contrasts two approaches to automation**

In an Anthropic interview about Claude Fable 5 dated September 17, 2026, Charlie Flanagan, Chief AI Officer of the investment firm Balyasny Asset Management (BAM), compared the firm's earlier way of working with its approach at that date. Every entry in the table is his account.

| Topic | Earlier | As of September 2026 |
|---|---|---|
| Guiding approach | BAM built expert systems and taught people to automate their existing processes. | BAM asks whether a better way to reach the outcome exists. |
| Role of AI | AI systems did search. | AI systems do work. |
| Merger-arbitrage deal analysis | The work took three to five days. | It takes less than one day, with human review before any material output is relied on. |
| A recurring central-bank analysis | It took roughly two days. | It takes approximately 30 minutes, and the Chief Economist retains review and judgment. |

Flanagan attributed the change in the first row to AI agents, which plan and carry out multi-step tasks. "Now we ask whether there is a better way to reach the outcome," he said.

He also gave a figure for how many agents were in use on individual teams. Some teams at BAM already had more than 300 of them running constant analysis over new data and information, which he said made those teams faster to insights and helped them avoid missing anything.

Looking forward, Flanagan argued that models, tools and data were by then able to do real work for hours on end, and that continuing to reimagine what is possible was a task for people. "The limits are really just our own imagination," he said, adding his prediction: "It is going to be an incredibly exciting next 12 months."